**Questions and answers: checking Claude's work in Chat and Claude Cowork**

*Is skimming a Claude Cowork report enough to verify it?*

It counts as real verification, like reviewing a diff or running a test, but looking only reveals visible errors. It misses wrong assumptions, missing context and claims that are plausible but false. A report can read cleanly and still cite the wrong source.

*What should a Cowork user ask in addition?*

Anthropic's curriculum suggests one Discernment check, a question for evaluating output, at each level. At Basic, ask what would make the output wrong before using it. At Middle, ask whether a connector pulled what you needed or only what was easy to find. At Lasting, ask when you last verified that a workflow still produces good work.

*What are the equivalent checks in Chat?*

At Basic, decide whether the response is usable or needs another turn. At Middle, read the thinking and judge whether the reasoning holds or Claude merely sounded confident. At Lasting, consider whether your Project supplies the right context or just more of it.

*What research is this based on?*

The curriculum draws on Anthropic's AI Fluency Index, which examines how people improve at working with Claude over time. It started with Chat data and was extended to Claude Code and Claude Cowork, reaching over 50,000 conversations across 11 behavioral AI fluency indicators. It tracks these patterns monthly.

*Where can an organization find material for its own Claude training?*

The AI Fluency framework and courseware are freely available, and signing up for the AI Fluency newsletter brings notice of new AI fluency research.